The cookbook-audit skill's checklist in the anthropics/claude-cookbooks repository covers both the structure of a cookbook notebook and its conclusion. Sections should progress logically, be broken up by headers, and teach through demonstration. Code blocks should have explanatory text before them and an account of what was learned after them. The conclusion should map back to the learning objectives, summarize what was accomplished, suggest ways to apply the lessons to the user's context, and point to next steps or related resources.